**My colleague says the ad search skill in Markifact's Claude plugin only covers Facebook and Instagram. Is she right?**

She has only part of the list. The `ad-library` skill in the Ad Library by Markifact plugin searches public ad libraries through Markifact, and its description names four of them for competitor ad research. The Meta Ad Library is the one covering Facebook and Instagram. The other three are the Google Ads Transparency Center, the TikTok Ad Library and the LinkedIn Ad Library. A marketer looking into a rival's LinkedIn or TikTok campaigns would therefore use the same `ad-library` skill as for a Facebook or Instagram search.